**Coming from a hosted-notebook background, I expected each Claude request to reconnect to "my" shell on the server. How does the API know which shell the bash tool should use?**

It doesn't know, because no shell exists on the API side. The Claude API is stateless, and nothing about your shell session travels from one request to the next. All shell state for the bash tool lives in your application, which holds the bash process and runs Claude's commands in it.

That leaves three decisions to your code: when the session starts, how long it stays alive, and when to restart it. Matching a conversation with Claude to the right bash process is therefore your application's job as well.